Technicians in a biology lab consult a protocol assistant, start a 40-minute incubation, and then return with the next question. By then the stored conversation has expired, and the whole prompt is processed again.

The app uses automatic caching on the Claude Messages API, a top-level `cache_control` field. Its value `{"type": "ephemeral"}` gives the default TTL (time to live) of 5 minutes, and those cache writes cost 1.25 times the base input token price. Adding `"ttl": "1h"` stretches the TTL to 1 hour:

```json
{ "cache_control": { "type": "ephemeral", "ttl": "1h" } }
```

One-hour writes cost 2 times the base input price. On Claude Opus 5.6, base input is $4 per million tokens, 5-minute writes are $5 and 1-hour writes are $8. The lifetime runs from the start of the request that writes or reads the entry. Automatic caching is unavailable on Amazon Bedrock (`bedrock-runtime`).